**Executor and advisor: who does what?**

*People keep saying "executor" and "advisor" about some Claude API tool. Which model is which, and do I relay messages between them?*

Those are the two roles in the advisor tool. The executor is the faster model, and the advisor is the higher-intelligence one. Consultation runs from executor to advisor and happens mid-generation, while the executor is still producing its response. Relaying isn't your task. The advisor tool is a server tool, meaning that it runs on Anthropic's infrastructure and your application needs no handler code for it. Consider it when you want a faster model doing the generating with a more intelligent model available to consult.